Not every failed refresh means sending the person back to sign in with Claude. In this beta feature, a new sign-in is the answer when the refresh token is expired or has stopped being valid, reported as `invalid_grant`. A request for an unapproved scope is corrected by dropping `scope` or limiting it to what the person approved, and it is reported as `invalid_scope`. A faulty client assertion, or **Offline access** disabled on the app's **Permissions** tab, produces `invalid_client`.